A scientist at a small biotech startup has just inherited a preclinical project. She agrees that it needs regular course correction but does not know what to set up first.

The Decision Tree Navigation skill in Anthropic's bio-research plugin lays out a workflow in three phases.

Phase 1 maps the decision tree: the initial plan, branch points, decision criteria and new information that could change the landscape. Phase 2 establishes a rhythm for switching levels, from daily Level 1 work (experiments, coding, analysis) and weekly Level 2 strategic evaluation up to monthly field reviews and quarterly career check-ins. Phase 3 handles decision points at each major branch, where the researcher steps back, generates 3 alternatives and decides whether to troubleshoot more or pursue one.

She would begin with the map, put the schedule on her calendar, and use Phase 3 when she reaches a major branch.